A small company generates release notes with Claude each time its mobile game ships. The developer tested everything on her laptop after a browser sign-in, and now she wonders how the build pipeline will click through that browser page with nobody watching.

The browser flow is the wrong tool there. Interactive login with `ant auth login` in the Anthropic CLI (`ant`) is meant for development on your own machine. Non-interactive workloads, which include CI, servers and containers, should use Workload Identity Federation instead.

`ant` reads Workload Identity Federation settings from environment variables. In its credential order, where the first match wins, they come after `ANTHROPIC_API_KEY`, `ANTHROPIC_AUTH_TOKEN` and a profile named by `--profile` or `ANTHROPIC_PROFILE`. She keeps the interactive login for her laptop, configures federation for the pipeline, and leaves those higher-ranked credentials unset there.